The Claude Help Center article "Report a Concern: Australian DIS Standard compliance" is where users in Australia can raise concerns about whether Anthropic complies with the Digital Industry Standard, known as the DIS Standard. It carries a reporting link for that purpose. The same article describes the eSafety Commissioner, Australia's independent online safety regulator, and explains how to report content to Anthropic.